Oskar has patched his local copy of the Anthropic SDK for Python and wants to hand a colleague one installable file so she can try the change in her own project.

CONTRIBUTING.md in anthropics/anthropic-sdk-python describes building a distributable version of the library from source. Either command does it:

```sh
$ uv build
# or
$ python -m build
```

The build creates two files in the `dist/` directory. One is a `.tar.gz` containing the source files. The other is a `.whl`, the wheel file, which can be used to install the package efficiently. The wheel is what Oskar sends along, and his colleague installs it by giving `pip` its path:

```sh
$ pip install ./path-to-wheel-file.whl
```

She substitutes the actual location of the file she received.